**Q: My framework replies 201 on POST, and my proxy sometimes sends a 301. Are those fine for Inference hooks verdicts?**

Neither one works. With Claude Enterprise Inference hooks, your AI security server has to return its verdict as HTTP 200 with a valid verdict body. Redirects aren't followed, and they count as failures. **Test connection** in claude.ai tells the related problems apart:

| Result | Meaning |
| --- | --- |
| Non-200 status | The server answered with a status other than 200. |
| Unparseable response | The server answered, but the body isn't a valid verdict. |
| Timeout | No verdict arrived within the timeout. |

Make the handler return 200, and enter a URL that answers directly without redirecting.